Sometimes a Ruby program must call the Claude API with one particular key rather than whatever the environment offers. That is the only case for passing a key explicitly. In ordinary local development the argument-free `Anthropic::Client.new` is better, since it picks up `ANTHROPIC_API_KEY`, `ANTHROPIC_AUTH_TOKEN` or an `ant auth login` profile. Any key without a single-workspace scope needs `workspace_id: "wrkspc_..."` repeated on every `create`. The constructor argument for the explicit case is `api_key:`.

```ruby
client = Anthropic::Client.new(api_key: "your-api-key")
```